# Timeline: Modeling a New Business from Year 0 to Its First Profit

This sequence shows when certain rules in `formulas.md`, the reference of the 3-statement-model skill in the model-builder plugin of `anthropics/financial-services`, come into play for a company that raises capital, loses money and then earns a profit.

**Year 0: the raise.** The equity raised now carries forward as beginning equity in Year 1. For any raise, the change in Common Stock/APIC on the balance sheet must match equity issuance in cash from financing.

**First sales.** Gross Profit is Net Revenue minus Cost of Revenue, the direct costs of producing what was sold. Net Revenue (also "Net Sales" or "Revenue") is Gross Revenue after returns, allowances and discounts. Starting from Gross Revenue is ruled out because it overstates true top-line performance.

**A loss year.** When pre-tax income (EBT) is zero or negative, nothing is drawn from the net operating loss (NOL) balance and taxable income is 0. Tax cannot turn negative; the loss produces an NOL asset. The matching deferred tax asset (DTA) is the ending NOL balance times the tax rate, and its increase is a non-cash benefit on the cash flow statement.

**The first profitable year.** With EBT above zero, the NOL used is the smaller of the beginning NOL balance and EBT × 80%, the post-2017 federal limit. Taxable income is EBT minus that amount, and tax follows:

```
Taxes Payable = MAX(0, Taxable Income × Tax Rate)
```

As the NOL is used, the DTA shrinks. ΔDTA is the current DTA minus the prior DTA, and a decrease is a non-cash expense on the cash flow statement.